**I'm new to keyless auth. spiffe-helper is writing my Idira SWA token to a file, but what do I pass to the Anthropic Python client so it uses it?**

Nothing at all. For an Idira Secure Workload Access (SWA) workload using Workload Identity Federation, the configuration lives in the environment: `ANTHROPIC_FEDERATION_RULE_ID`, `ANTHROPIC_ORGANIZATION_ID`, `ANTHROPIC_SERVICE_ACCOUNT_ID`, `ANTHROPIC_WORKSPACE_ID`, and `ANTHROPIC_IDENTITY_TOKEN_FILE`. With those set, the Python SDK's no-argument constructor reads the JWT-SVID, the short-lived identity token that spiffe-helper writes to the path in `ANTHROPIC_IDENTITY_TOKEN_FILE`. Run this where the workload runs:

```python
import anthropic

client = anthropic.Anthropic()

message = client.messages.create(
    model="claude-opus-5-6",
    max_tokens=1024,
    messages=[{"role": "user", "content": "Hello, Claude"}],
)
print(next(block.text for block in message.content if block.type == "text"))
```

The last line prints the first text block of the Claude API's reply.